**Briefing: the merchant agent in `/scaffold-commerce-agent`**

In the anthropics/commerce-agents packages, the merchant agent works for an operator over a `MerchantBackend`. Its writes are staged changes, and the host applies them. Its counterpart, the shopping agent, serves a customer over a `StorefrontBackend`; a project that builds both gets two sibling modules with separate backends, configs, skills directories, and sessions. The `/scaffold-commerce-agent` command in the commerce-builder Claude Code plugin asks several questions specific to the merchant role.

**Systems.** One system sits behind each backend method: metrics, listings, inventory and order issues, pricing, and campaigns. The user marks each as live, sandbox, not wired yet, or absent. Absent means the business has no such system, as a venue has no restocks. Not wired yet is the default, and a data export yields a fixture-backed backend.

**Missing figures.** The domain question asks which of traffic, conversion, average order value, unit cost, campaign spend or revenue, stock alerts, and order issues the platform cannot supply. By default every figure is assumed available.

**Approval.** The approval surface is where a change gets approved: a portal button, a console prompt, a review queue, or none yet. The answer becomes `MerchantAgentConfig.approval_surface`. A second setting decides who enforces approval.

- Under `require_host_approval=True`, the default, `apply_change` succeeds only for a change that the surface marked approved. Nothing typed in chat alters that.
- Under `False`, a per-change approval in chat is the approval, and only the model enforces it. The command says to choose this after running the evals on the model you ship.

Claude is told to describe both settings and let the user choose.